Type safety is what you give up by writing Claude API messages as hash literals in Ruby. A value like `{role: "user", content: "Summarize this note."}` is accepted by the Anthropic Ruby SDK, yet it isn't typesafe. An equivalent, typesafe request wraps each message in `Anthropic::MessageParam.new`:

```ruby
anthropic = Anthropic::Client.new
anthropic.messages.create(
  max_tokens: 1024,
  messages: [Anthropic::MessageParam.new(role: "user", content: "Summarize this note.")],
  model: Anthropic::Model::CLAUDE_OPUS_5_6
)
```

You can go further and hold the entire request in `params = Anthropic::MessageCreateParams.new(...)`, then send it with `anthropic.messages.create(**params)`.